**Since `anthropic` Python SDK 1.x runs on `httpx2`, I assume every mocking and tracing tool has an `-httpx2` edition I should install. Which ones do I need?**

None; swapping packages is not the recommended remedy. When traces or mocks go missing on SDK 1.x, the cause is that tools such as `respx`, `pytest-httpx` or OpenTelemetry's `HTTPXClientInstrumentor` patch `httpx` while the SDK uses the `httpx2` fork. Keep the tools you have and alias the module before they, or `httpx`, are imported:

```python
import httpx2

httpx2.alias_httpx()
```

That goes at the top of the application entry point for instrumentation, or in an early pytest plugin for tests. Should you come across a package named `*-httpx2`, verify that it is a real, populated release before your project depends on it.